**Where did this question mark come from?**

*Odd one. We inherited a Python handler for Claude's text editor tool, and after a `str_replace` edit there was a stray `?` in the saved file. Is the handler corrupting text?*

Check how the handler opens the file for the write-back. A Python implementation of `str_replace_based_edit_tool` can use this:

```python
with open(file_path, "w", encoding="utf-8", errors="replace") as f:
    f.write(new_content)
```

Here `new_content` is the file's text after the replacement. With `errors="replace"`, any invalid Unicode is written as `?`, so if your handler has that argument, it is a likely origin of the character. The choice is deliberate: an error raised during this write would leave the file empty. Substituting `?` lets the write finish and keeps the rest of the edited content on disk.